A startup's automated pull-request fixer runs on Claude Managed Agents with Claude Opus 5.5 at `medium` effort. To save money, a developer proposes handing smaller coding chores to Claude Haiku 5.5 subagents, which are worker agents the main agent can call.

That plan should be compared with lowering effort first. On Anthropic's internal coding benchmark on Claude Managed Agents, Haiku 5.5 subagents were an alternative to lowering effort and did no better. Adding them to Claude Opus 5.5 at `medium`, with a short delegation prompt, cut cost per attempt by 32% and the pass rate by about 4 percentage points (95% interval 1.3 to 7.1). A mix of `low` and `medium` without subagents would give about the same at that cost. The developer can run Opus 5.5 alone at both levels, then see whether the subagent setup beats that curve.